The Claude Team plan for scientists, Anthropic's discounted plan for academic and nonprofit research groups, has an option for extra usage beyond its Standard and Premium seats. When a project outgrows the capacity that the group already has, the group can apply for extra usage credits. The application goes through AI for Science, Anthropic's grant program for ambitious research.